`extra_headers={"X-Api-Key": omit}` in Python has stopped keeping the API key off a request in the SDK for Claude API version `2026-10-21`. So have `option.WithHeaderDel("X-Api-Key")` in Go, `'extraHeaders' => ['X-Api-Key' => null]` in PHP and `extra_headers: {"x-api-key" => nil}` in Ruby. Aim each one at `Authorization`, written `"authorization"` in Ruby:

```python
extra_headers={"Authorization": omit}
```

PHP code that did this for a whole client removes the header in a middleware. Skip the change if the request still needs its authentication token, because removing `Authorization` drops the token too.